`onFailure` and the other names inside a Claude Code hook set from the Enterprise Admin Console (Claude Code 2.1.336 or later) have to be spelled exactly, because Claude Code gives no warning for a misspelled one such as `onfailure`. A misspelled matcher, the value that selects which tools the hook covers, passes without a warning too. An administrator should therefore test the hook with a change that it must block.